Cardboard is an AI video editor in the Claude marketplace, and its listing describes several cleanup and search features. It says Cardboard can remove pauses, filler words and bad takes from a recording. The listing adds that Cardboard can find the exact moment someone said something, and that it can drop in stock or archival B-roll, meaning supplementary footage, where it fits.